A proposal writer uploaded several skills to the assistant in Word and heard that a colleague's disappeared after a Windows Office update. She wants hers kept somewhere other than this one laptop.

Claude for M365 keeps uploaded skills in storage on the device, which a Microsoft 365 update on Windows can replace with an empty folder. **Save to claude.ai** puts a skill in her Claude account. She opens the **Skills** menu, hovers over a skill that she uploaded, and clicks the cloud icon.

The icon appears only when the add-in connects to claude.ai with a Claude account. Third-party platform deployments, including those managed from the Enterprise Admin Console, and Claude for Government have no cloud icon. Users there keep the original file of each skill that they upload, and copy the text of a drafted or edited skill from **Edit skill**.